Three header names matter on a Claude API 429 (`rate_limit_error`):

- `retry-after` gives the number of seconds to wait before retrying.
- `anthropic-ratelimit-*-limit` reports your limits.
- `anthropic-ratelimit-*-remaining` reports how much quota is left.

The asterisk is a wildcard, so the last two entries each describe a group of headers. Code that reads `retry-after` must tolerate its absence, because a 429 caused by the usage tier's monthly spend cap does not include it.